**Am I right that user permissions in the Anthropic API Console can be set for one Workspace at a time?**

You are. Workspaces are unique environments in the Anthropic API Console, introduced on September 10, 2024 to help developers manage multiple Claude deployments, and user permissions can be assigned at the workspace level. Anthropic lists this capability as streamlined access control and says that it improves account security. Because a Workspace groups API keys, usage data and settings around a project or an environment, such as production, the permissions you assign can follow that same grouping.